**Setting a Claude Tag Bundle's instructions from Java**

Setting the instructions of a Claude Tag Bundle through the Anthropic Java SDK became possible on 2026-11-16, when version 3.9.0 added the operation called Update Bundle. Two earlier releases had also covered Claude Tag. On 2026-11-10, version 3.8.0 put Claude Tag metrics into the analytics summaries and users reports and gave Slack channel settings a `reply_mode`. On 2026-10-23, version 3.3.0 supplied Claude Enterprise organizations with the Claude Tag endpoints.